A database administrator runs a maintenance agent that occasionally needs powerful rights, but she does not want it holding them all day. Anthropic's guide "Zero Trust for AI agents" recommends dynamic privilege adjustment based on task requirements. This is the Enterprise tier of privilege scoping, the practice of determining when permissions apply and how long they last, and Enterprise is the tier the guide says most organizations should aim for. She elevates the agent's permissions only when a specific task requires them, returns the agent to baseline permissions after the task completes, and logs all privilege changes. The guide compares this to an operating system prompting for an administrator password and then returning to standard permissions afterward. Access granted this way avoids the persistent exposure created by static permissions that stay active indefinitely.